**What to audit after restricting methods to a host in Claude Tag**

If a `PATCH` request reaches a host that was supposed to accept only `GET` and `POST`, look for a credential or a second allow entry that matches it, since either one lets an unlisted method through. The restriction itself comes from a Bundle's allow entry that names the host and lists the permitted verbs in `methods`, chosen among `GET`, `HEAD`, `POST`, `PUT`, `PATCH`, `DELETE` and `OPTIONS`. This behavior applies to domain entries in the Claude Tag API, which is in beta and limited to Claude Enterprise organizations.